A clinic software team has signed Anthropic's Business Associate Agreement (BAA) and enabled HIPAA readiness for its intake-summary service on the Claude API. To debug a bad summary, an engineer wants to paste a real patient record into a personal Claude Pro chat, or open the file in Claude Code.

Neither route is covered. HIPAA readiness, the arrangement for processing protected health information (PHI), excludes the Claude consumer products: the Claude Free, Pro, Max, and Ultra plans. It also excludes Claude Code.

The coverage applies to the Claude API (`api.anthropic.com`) for eligible features. The engineer should reproduce the problem by sending the record through an eligible API feature in the HIPAA-enabled organization, and should give the chat app and Claude Code only material that contains no PHI.